**I barely chat with Claude, but I run Claude Code daily on my Pro plan. I assumed the training toggle was only about chats. Is it relevant to me?**

It is. For consumer plans such as Claude Free, Pro and Max, the model training setting covers coding sessions as well as chats, and that includes Claude Code used from an account on one of those plans.

The setting is "Help Improve Claude" under Settings > Privacy. With it off, Anthropic won't use new or previously stored coding sessions in future model training. Data in training already started or in models already trained stays included, and conversations flagged by safety classifiers may still be used for trust and safety purposes.